A job description can be the direct starting point for a candidate search in Claude: a user can launch an agent from it, and that agent works on finding candidates. Questions about usage, projects and outreach can be asked through the same connection, as a way of exploring sourcing insights. These capabilities are what the Claude marketplace listing for Juicebox says users get once they connect Juicebox to Claude.